Choosing between two warehouse leases, a logistics coordinator named Emeka asks Claude which one to take. The reply picks the cheaper site and talks about little except rent. Emeka wanted the drivers' commute and next year's growth weighed as well.

Process steps fit his situation. In this prompting approach, the prompt gives Claude specific steps to follow so that it doesn't jump straight to the final output. It is particularly useful when Claude should think through a problem systematically or consider multiple perspectives before arriving at a final answer.

```
Recommend one of these two leases. Follow these steps:
1. Compare the total cost of each site
2. Consider each site from the drivers' perspective
3. Consider each site from the finance team's perspective
4. Assess room for growth
5. Give a recommendation
```

The recommendation comes last, after each viewpoint has had its own step.